An operations analyst at a regional bank is planning a cleanup tool for Zoom Contact Center. It should remove asset items and also delete whole assets from the shared library. She assumes a single delete permission covers both jobs.

The granular scopes reference in the partner-built Zoom plugin (in Anthropic's knowledge-work-plugins GitHub repository) shows otherwise. That file lists the OAuth scope, meaning the permission string, for each Zoom API endpoint, and its Asset Library table splits the deletions:

```
Delete asset items:       contact_center:write:asset_library:admin
Delete an asset:          contact_center:delete:asset_library:admin
Delete an asset category: contact_center:delete:asset_library:admin
```

"Delete asset items" sits under the write scope, despite its name. Deleting an asset or an asset category sits under the delete scope. A tool that performs both kinds of removal needs both `contact_center:write:asset_library:admin` and `contact_center:delete:asset_library:admin`.